**One user, two buckets or none**

Suppose a member of a Claude Enterprise organization makes some connector requests on an organization-managed credential (Enterprise Managed Auth) and others on a personal credential during the same day. That person is counted once in each authentication bucket. A colleague whose requests involved no stored credential is missing from both. The buckets therefore overlap and leave gaps instead of dividing users into two groups. They are `managed_auth_distinct_user_count` and `individual_auth_distinct_user_count` in the Claude API's `GET /v1/organizations/analytics/connectors` response, which requires the `read:analytics` scope.